A subtitle-syncing service keeps a hand-written allowlist of models that may issue shell commands, and it contains only Opus, Sonnet and Haiku names. When a teammate points the agent at `claude-fable-5-2`, the service's own check refuses to attach the tool. The allowlist is too narrow. The Claude API's bash tool, through which Claude requests commands for the application to run, also supports the Fable and Mythos families.

The Fable models to add are `claude-fable-5-2`, `claude-fable-5-1` and `claude-fable-5`. The Mythos models are `claude-mythos-5-2`, `claude-mythos-5-1`, `claude-mythos-5` and `claude-mythos-preview`. The tool definition stays the same, as this Python SDK request shows:

```python
client = anthropic.Anthropic()

response = client.messages.create(
    model="claude-fable-5-2",
    max_tokens=1024,
    tools=[{"type": "bash_20250124", "name": "bash"}],
    messages=[{"role": "user", "content": "List the subtitle files here."}],
)
```